A `GET` request to the following URL, with `{bundle_id}` replaced by the identifier of a Claude Tag Bundle, reads back the hosts allowed or blocked by that Bundle:

```
https://api.anthropic.com/v1/organizations/claude_tag/bundles/{bundle_id}/domains
```

The host is `api.anthropic.com`, and the path runs through `organizations`, `claude_tag`, `bundles`, the Bundle's ID and `domains`. In the Claude API this method and path make up the beta endpoint List Bundle Domains.